Passing the Anthropic SDK a token provider that pulls JWT-SVIDs from the SPIRE Agent socket is possible in every SDK language but one. In the exception, the SPIFFE identity token has to arrive on a file path: something like spiffe-helper writes it, and the `ANTHROPIC_IDENTITY_TOKEN_FILE` environment variable points to it for Claude API federation. That file-only language is Java, whose SDK takes no token provider.